# Intake form for a tunnel support request (Claude Enterprise MCP tunnels)

Fill in these fields before anyone reads a log. Each answer changes which instructions apply or what you type.

**Field 1: What does the tunnel's page in claude.ai show?**
A **Beta** badge, a **Beta token**, or no **Connect tokens** section marks a research preview tunnel. The Claude Enterprise checks cover such a tunnel only when it runs release 3.0.0 or later. If the release is older, stop here: the paths open to you are the upgrade from research preview or your Anthropic account team.

**Field 2: How was the tunnel stack deployed?**
Helm and Docker Compose each have their own commands. For Argo CD, `kubectl apply` or Kustomize, fall back on the Helm instructions wherever the tool has none of its own, unless a step tells you differently.

**Field 3: What is the install called?**
Helm commands assume `values.yaml` and the name `mcp-tunnel` unless a step says otherwise. Any other name replaces `mcp-tunnel` in every step and command, on linked pages too. All Helm log commands share one shape, in which `<container>` is `tunnel-client` (the component that connects to Anthropic) or `mcp-proxy` (the component that routes to your MCP server):

```bash
kubectl -n mcp-tunnel logs -l app.kubernetes.io/component=gateway -c <container> --prefix --tail=-1
```

**Field 4: Paste the result of the connection search.**
For an install named `tunnel-west`, the search reads:

```bash
kubectl -n tunnel-west logs -l app.kubernetes.io/component=gateway -c tunnel-client --prefix --tail=-1 |
  grep -E "relay authenticated|at capacity"
```

An empty result in the first seconds is not yet a finding. Run the search a second time and paste that output. Only a repeated search without `relay authenticated` is filed as a tunnel client that never connects.